**Java shop, brand new to MCP. Our agent has one MCP server configured and the sandbox network is restricted. How do we let it connect?**

You have a choice of two settings in a Claude Managed Agents cloud environment (beta) with `limited` networking. One is to put the server's hostname in `allowed_hosts`, the list of hosts that the sandbox may reach (`allowedHosts` in the Java SDK). The other is to set `allow_mcp_servers` to `true`, which permits outbound access to the MCP server endpoints configured on the agent even when `allowed_hosts` doesn't list them.

In the Java SDK that flag is `allowMcpServers`. Capitalization differs elsewhere: `allowMCPServers` in PHP, `AllowMcpServers` in C# and `AllowMCPServers` in Go. It defaults to `false`, and with neither setting in place, session creation fails with a 400 error.